A warehouse inventory assistant built on Claude calls a stock lookup tool before answering. Its eval logs keep only the final reply, so the developer can't tell whether a wrong count came from the lookup or the answer.

The `/claude-api hillclimb` workflow, which reruns a fixed eval while improving an app, stores the whole exchange in a trace file named `traces/<id>_rep<k>.json`, one for each case id and repetition number. The file holds the verbatim conversation as a JSON list of `{role, content, thinking?, name?}` turns. `thinking` and `name` are optional, and `role` is one of `system`, `user`, `assistant`, `tool_call` or `tool_result`.

```json
[ {"role": "system", "content": "You answer stock questions."},
  {"role": "user", "content": "How many blue crates are left?"},
  {"role": "tool_call", "name": "lookup_stock", "content": "blue crates"},
  {"role": "tool_result", "content": "14"},
  {"role": "assistant", "content": "There are 14 blue crates left."} ]
```

With tool calls and results saved as turns, she can read each step in order.